With automatic pause turned on in Claude Managed Agents risk detection, a resume is not necessarily final. An administrator can click **Resume**, confirm with **Resume agent**, and see new sessions start, yet the next check is still able to pause that agent again. A pause stops running sessions, blocks new ones and ends the sandboxes of all the agent's sessions.